# Preflight checklist for replaying captured conversations against the prefix check

A replay experiment resends recorded Claude API requests to see whether their `thinking` blocks survive the preserved-thinking prefix check, which tests that the conversation ahead of each block is unchanged. Four conditions decide whether the result means anything.

- [ ] **The capture holds the bytes that were sent.** Record requests at the HTTP layer. If the capture is regenerated from ORM rows or domain objects, the re-serialization that the check catches disappears from it.

- [ ] **The API key matches the capture's origin.** Use a key from the organization that produced the conversation. Under another organization's key the blocks are still dropped, but no diagnosis is given, and the drop tells you nothing about your harness (the code that assembles requests).

- [ ] **The sample actually replays thinking.** Three kinds of traffic give the check nothing to examine: the opening request of a conversation, follow-ups to short turns that returned no thinking block, and requests from a harness that strips thinking. On every run, look at how many thinking blocks were replayed first and how many were dropped second. Zero drops out of zero replays is not a pass.

- [ ] **The mode fits the question.** Two questions need two setups:

| Question | Setup |
|---|---|
| Where does production edit history? | Beta header `thinking-binding-controls-2026-08-01` alone |
| What does enforcement cost? | The header plus `thinking.block_binding.prefix_mismatch_behavior` |

With the header alone, a request that gets no error logs each failure as `thinking_mismatch_allowed` and keeps every block, so that run cannot serve as an enforcement test.